**`if details := paused.stop_details:` in Python resume code**

This assignment expression opens the token lookup for Resumable Messages (Claude API, beta) in the Python SDK. It skips the lookup when the final message `paused` has no `stop_details`. The `match` then reads `details.resumption` for three stop types, and the last test allows a resuming request only when the type is `available`.

```python
resumption = None
if details := paused.stop_details:
    match details.type:
        case "max_tokens" | "server_timeout" | "pause_turn":
            resumption = details.resumption

if resumption and resumption.type == "available":
    token = resumption.token
```